Lina Ochman's Claude SMB Tour article, dated September 10, 2026, gives small business owners Anthropic's position on data. Owners control whether their conversations are used to improve Claude, and on Team and Enterprise plans Anthropic does not train on them by default. Existing permissions carry over as well: if an employee can't see something in QuickBooks today, they can't see it through Claude.